**Q: We've piled up a lot of custom subagents over the months, and Claude Code now shows `Agent descriptions are over the 15.0k-token limit`. What's the way to make it go away?**

Bring the combined total down to within the estimated 15,000-token limit. Claude Code counts each non-built-in agent's name plus its `description` frontmatter, which gives you two things to change:

- **Shorten descriptions.** Edit the `description` frontmatter in your agent files, such as those in `.claude/agents/`. You can also ask Claude to trim them for you, as the warning itself suggests.
- **Remove unused agents.** Delete the agent files you no longer use, which takes both their names and their descriptions out of the total.

Until you do, Claude Code keeps loading every agent despite the warning.